**"Sharp junior, not an oracle": reviewing Claude Code's work**

"Sharp junior, not an oracle" is the recommended way to regard Claude Code, Anthropic's AI coding agent. It translates into two practices. Review the diffs, meaning the changes made to your files, before you commit them, because Claude can be confidently wrong. Also verify any change that touches a critical path in your code. These two practices sit alongside starting in plan mode and running `/init` early as the four habits of people who use it daily.